An instruction attached to one item in a list may be meant for all of them, yet Claude Sonnet 5 will not quietly assume so, nor will it guess at requests left unspoken. This is literal instruction following, and it is most pronounced when effort, the Claude API setting that trades intelligence against token spend, is set to a lower level. Naming the scope outright solves it, as in "Apply this formatting to every section, not just the first one."